Rejecting `none` and every HMAC algorithm is an absolute rule for authorization servers that take agent JWTs from Claude Managed Agents. The acceptable algorithm comes from the issuer's key: look it up with the JWT's `kid`, require the JWT's `alg` to be the same as the key's (currently `ES256`), and verify the signature with that key. Together these steps make up the signature check for workload authorization grants, a beta feature offered by request.